Rotating a `github_repository` token (the only type currently supported) with AWS credentials means signing the curl call using `--aws-sigv4 "aws:amz:$AWS_REGION:aws-external-anthropic"` and `--user "$AWS_ACCESS_KEY_ID:$AWS_SECRET_ACCESS_KEY"`. The example also passes `x-amz-security-token: $AWS_SESSION_TOKEN`, `anthropic-workspace-id: $ANTHROPIC_AWS_WORKSPACE_ID`, `anthropic-version: 2026-10-21` and `anthropic-beta: managed-agents-2026-04-01`. The URL is `https://aws-external-anthropic.$AWS_REGION.api.aws/v1/sessions/$SESSION_ID/resources/$RESOURCE_ID`, which is how Claude Platform on AWS exposes the beta Update Session Resource endpoint.